DualEntry's plugin for Claude can capitalize fixed assets with full depreciation schedules, its Claude marketplace listing states. Five of its tools concern fixed assets: `create_fixed_asset`, `preview_fixed_asset_schedule`, `get_fixed_asset_schedule`, `patch_fixed_asset` and `delete_fixed_asset`. Two more cover depreciation books: `get_depreciation_book` and `list_depreciation_books`. The plugin works on a user's DualEntry accounting data.